Minor standard-of-care drugs, as the asset-comps synthesis phase in the `anthropics/life-sciences` repository defines them, are marketed Level 2 competitors present only as baseline standard of care, such as older generics, which the subject asset (the drug being mapped) is unlikely to be compared with or to replace. Each receives one bullet of 1-2 sentences under "Other programs" in place of a paragraph and a category table row. The usual first treatment also keeps its row in the Main rivals table. When unsure, Claude is told to write the paragraph.